**Claude for M365 chat history on a second device**

Claude for M365 keeps chat history in the browser storage of the webview that Office provides on each device. That storage is per device and does not sync. A person who has conversations on one computer and then opens the add-in on another finds no conversations there, even though they are the same user.